**Event deltas have no replay**

Event deltas in Claude Managed Agents, the `event_delta` text previews requested with `event_deltas`, are never replayed. A connection opened after a model request has started gets no deltas for that in-flight request, and reconnecting does not bring back the ones that were missed. For a child thread, attach the watcher as soon as `session.thread_created` arrives, which catches the child's work from its first response onward. Thread-stream deltas use the `managed-agents-2026-04-01` beta header and need `anthropic>=0.118.0` in Python.